# Code review: an Entra `oidc` block for the Claude apps gateway

**Goal of the change:** authenticate the Claude apps gateway to a Microsoft Entra tenant with a certificate, and send identity provider (IdP) requests through the company's forward proxy.

Submitted `gateway.yaml` fragment:

```yaml
oidc:
  issuer: https://login.microsoftonline.com/<tenant-id>/v2.0
  client_id: <application-id>
  client_secret: ${OIDC_CLIENT_SECRET}
  token_endpoint_auth_method: private_key_jwt
  client_assertion:
    private_key_pem: /etc/gateway/idp-client.key
    certificate_pem: /etc/gateway/idp-client.crt
```

**Comment 1, blocking.** Drop `client_secret`. The gateway won't start if it is set alongside `private_key_jwt`. Please also confirm that the gateway server runs Claude Code v2.1.284 or later, which certificate authentication requires.

**Comment 2, blocking.** The two `client_assertion` values are bare paths, but these fields expect the PEM contents. Wrap them in `${file:/path}` so that the gateway loads the files at boot.

**Comment 3.** Inspect `idp-client.crt`. Startup is refused unless it is a single PEM certificate, with none of its chain attached, whose public key matches the private key.

**Comment 4, blocking.** Nothing here routes IdP traffic through the proxy. This deployment doesn't use proxy-only egress, so the default applies: discovery, JWKS, token and userinfo requests go straight to the IdP. Add `use_proxy: true` (v2.1.227 or later) and set `HTTPS_PROXY` or `HTTP_PROXY` to an `http://` proxy URL in the gateway's environment. Proxying doesn't switch off `ca_cert_pem` or the SSRF guard; both still apply.

Revised fragment:

```yaml
oidc:
  issuer: https://login.microsoftonline.com/<tenant-id>/v2.0
  client_id: <application-id>
  token_endpoint_auth_method: private_key_jwt
  client_assertion:
    private_key_pem: ${file:/etc/gateway/idp-client.key}
    certificate_pem: ${file:/etc/gateway/idp-client.crt}
  use_proxy: true
```